**Calculating when prompt caching pays off on Claude Opus 4.6**

Prompt caching has two prices: one for writing tokens into the cache and one for reading them back. On Claude Opus 4.6 a write costs more than ordinary input and a read costs much less. Prices are per MTok (million tokens):

- Base input: $5
- 5-minute cache write: $6.25
- 1-hour cache write: $10
- Cache read: $0.50

Take a 200,000-token product manual (0.2 MTok) sent with ten questions, and suppose that the first request writes it and the other nine read it.

| Approach | Arithmetic | Cost of the manual |
| :-- | :-- | :-- |
| No cache | 10 × 0.2 × $5 | $10.00 |
| 5-minute write | 0.2 × $6.25 + 9 × 0.2 × $0.50 | $2.15 |
| 1-hour write | 0.2 × $10 + 9 × 0.2 × $0.50 | $2.90 |

A write that is never read loses money: $1.25 or $2.00 against $1.00 uncached. Each read saves $4.50 per MTok, so the 5-minute premium of $1.25 is recovered by one read and the 1-hour premium of $5 by two.

These results hold for Claude Opus 4.6 only, because the read rate varies by model. Claude Opus 4.6 bills reads at 10% of base input. Claude Opus 5.6, Claude Opus 5.5, Claude Sonnet 5.6 and Claude Sonnet 5.5 bill 5%. Claude Fable 5.2, Claude Fable 5.1, Claude Mythos 5.2 and Claude Mythos 5.1 bill 2.5%.

Claude Opus 5.6, the current Opus model and the suggested successor, also starts from lower base prices ($4 input and $20 output, against $5 and $25). Its reads come to 5% of $4, or $0.20 / MTok.